**Our developers in an EU region get `model <id> is not available on bedrock` through Claude apps gateway. Is the model simply not offered there?**

Check the gateway log first. If it shows `runs only through an inference profile here`, the problem is the ID: the gateway sent a bare foundation-model ID, which the region doesn't serve on demand. Gateways before v2.1.295 log AWS's own refusal instead, which contains `with on-demand throughput`.

Fix it in the gateway's configuration. Under `models:`, map the model to the cross-region inference profile ID for the geography of the Amazon Bedrock upstream. For an upstream in an EU region, that is an `eu.` ID.